**Q: Where does "make Claude write less" rank among prompt edits? I had it filed as a minor billing tweak for our Claude API product.**

Its rank depends on whether your product is latency-bound, meaning response time is a binding constraint. Output tokens are a latency lever as well as a cost lever, because users perceive streamed tokens directly as waiting time. In a latency-bound product, output-token prompting (wording that leads Claude to produce fewer output tokens) rises in priority.

One customer self-reported cutting output tokens by about 11% with quality flat or up, though that is a practitioner report and not a benchmark measurement. If you use a brevity cap, remember that it saves through shorter replies, a quality tradeoff. Track the median reply length and test on your own eval.